Claude Code can't fetch an intermediate certificate that an LLM gateway leaves out of its TLS chain, whereas the Claude Desktop on third-party (3P) app can get one on its own. This difference explains how Claude tab sessions can fail with `UNABLE_TO_VERIFY_LEAF_SIGNATURE` while the app appears to connect. For that reason, a passing in-app connection test is not proof that the gateway sends its intermediate certificate.